**Updating an artifact in place and naming an untitled page**

A revised page can replace the content of an artifact that is already published, with no second artifact appearing. In the TypeScript Agent SDK, the `Artifact` tool does this when the publish input carries `url`, which targets the existing artifact. A separate need arises when the HTML file lacks a `<title>` tag: the name shown in the browser tab and gallery then comes from the `title` field.

```json
{ "file_path": "dashboard.html", "url": "<existing artifact URL>" }
```

Both fields apply to publishing, which API-key sessions do not qualify for. Agent SDK sessions also start with this tool turned off by default.